**What `bucket_name` accepts**

`bucket_name` in an Amazon S3 `provider_config` has to be globally unique and between 3 and 63 characters long. Only lowercase letters, digits and hyphens are allowed, dots are not, and both the first and last character must be a letter or digit. One more rule applies when registering External Storage for Enterprise Frontier Safeguards (beta) if the setup file from the Claude Console will create the bucket: don't give it the name of a bucket that you already own.